A chatbot that offers users several choices in one Zoom Team Chat message has room for no more than 5 buttons, and no button label may exceed 40 characters. An approval card with "Approve", "Reject" and "View Details" buttons, for example, uses three of the five and stays inside both limits. The two figures come from the limitations table of the message card reference in the Zoom plugin, a partner-built Claude plugin in the anthropics/knowledge-work-plugins repository.